**Mapping filesystem failures to messages for Claude**

*Two cases in my text editor tool handler, Claude API: path doesn't exist, and access is blocked. Suggested text for each?*

For a path that doesn't exist, whether Claude tried to view the file or modify it, the example text is "Error: File not found".

For permission trouble, the example text is "Error: Permission denied. Cannot write to file." This category spans creating, reading and modifying files, so all three kinds of access should be covered by your handler.

Each message travels in a `tool_result` block, the block your application uses to answer a `str_replace_based_edit_tool` call, with the error flag set:

```json
{
  "type": "tool_result",
  "tool_use_id": "toolu_01A09q90qw90lq917835lq9",
  "content": "Error: File not found",
  "is_error": true
}
```

Place that block in the `content` of a user-role message.